# Questions and Answers on the Zoom Contact Center iOS SDK

These answers follow the iOS reference map in the contact-center skill of the Zoom plugin, a partner-built Claude plugin in Anthropic's knowledge-work-plugins repository. The plugin helps with planning, building and debugging Zoom integrations, and the map is its index of names for the Zoom Contact Center iOS SDK.

**Which types does the map count as core?**

Four types carry that label. They are `ZoomCCInterface`, `ZoomCCContext`, `ZoomCCItem` and `ZoomCCCampaignInfo`.

**What are the service lifecycle methods?**

The map names four of them, in this order: `initializeWithItem`, `login`, `logout` and `fetchUI`. It lists them as one group among the SDK's key methods, separate from the interface group and the video group.

**Is there a key method specific to video?**

Yes, the map's video group contains a single entry:

```
handleRejoinVideoOpenURL:item:videoDelegate:complete:
```

The name has four colon-terminated parts, which are `handleRejoinVideoOpenURL:`, `item:`, `videoDelegate:` and `complete:`.

**Has any method been deprecated?**

The map carries one deprecation note, and it concerns `onService:error:detail:`. That three-part method is deprecated in the SDK.

**What should an app use in its place?**

According to the map, the method to use is `onService:error:detail:description:`. The two names share their first three parts and differ only in the final `description:`, so they are easy to confuse when reading code quickly.